**Decision guide: six responses to a cease-and-desist letter**

In receive mode, step 4 of the cease-desist skill in the ip-legal plugin (Anthropic's claude-for-legal repository) tells Claude to present 4-5 options with tradeoffs and to recommend one with two sentences of specific rationale. The skill lists six.

**A, comply quickly.** This fits when the claim is colorable (a reasonable practitioner would make it), compliance is cheap and the fight isn't worth it. The concession may be cited later and may embolden future assertions. Confirm compliance narrowly in writing without conceding the broader theory.

**B, negotiate.** Choose it when a license, coexistence or rebranding timeline resolves the matter, and start with a holding letter and a negotiation track. It commits time, and settlement protection under FRE 408 or a state equivalent attaches from substance and context, not labeling alone.

**C, respond firmly (reject).** A weak, overbroad or factually wrong claim suits this. It locks in a position, and the response becomes an exhibit if the claim is in fact colorable. The reply can go through `/ip-legal:cease-desist --send`, reframed as a response.

**D, ignore (and preserve).** This needs a frivolous claim, a sender with no apparent capacity to sue and a deadline without legal consequence. Silence can be used as non-denial in some contexts, a filing may follow, and a legal hold is required regardless.

**E, pre-empt with a declaratory judgment action or cancellation.** It fits real business uncertainty, a weak claim and a benefit from one's own forum. It creates a lawsuit and needs budget and leadership sign-off. Claude escalates to outside counsel and does not draft.

**F, file to cancel their mark (TTAB) or invalidate their copyright registration.** The rights themselves must be vulnerable. It is slow, expensive, public and separate from the dispute, and goes to outside counsel.